A Claude Code user can send feedback about a session to Anthropic along with a portion of the transcript or a model response's ID. The Compliance API may log that report in `GET /v1/compliance/activities`, with the session named in `session_id`, but some reports of this kind generate no entry, so the feed is not a complete list of them. Entries that do appear have the type `ccr_session_feedback_submitted`.